**What to set up before asking for a board deck**

Local file access comes first: it is granted in Claude Desktop. Next, one or more of Slack, Google Drive or email must be connected, since a single connected source is the minimum. A prompt that includes live dashboard checks, such as reading Looker or Delighted, adds Claude in Chrome to the list. With those pieces ready, Claude Cowork can research across the tools and build the presentation. Supplying last quarter's board deck helps with comparison but is not required.